**Q: I host an MCP server inside my TypeScript Agent SDK app, and its tools are slower than the rest. I thought `MCP_TOOL_TIMEOUT` was the only knob. Do I have to raise it for everything?**

No. Claude Agent SDK for TypeScript 0.3.248 added a per-server `timeout` for SDK-hosted MCP servers, which are the ones created with `createSdkMcpServer`. Pass it when creating the server, alongside that server's other settings:

```ts
createSdkMcpServer({ timeout })
```

The value overrides `MCP_TOOL_TIMEOUT` for that server's tool calls only, so you can give the slow server its own limit and leave `MCP_TOOL_TIMEOUT` untouched. This setting was added for SDK-hosted servers, and it requires version 0.3.248 or later.